**Decision guide: changing what a billing member can do in Claude Platform workspaces**

A finance lead holds the `billing` role in your Claude Platform organization. That organization role automatically gives them the Workspace Billing role, just as organization admins automatically hold Workspace Admin in all workspaces (the divisions that separate projects, environments or teams). Find the request that matches yours.

**They need more control in a workspace.** Upgrade them to Workspace Admin. This is the only workspace role change permitted for someone who holds the organization admin or billing role.

**They should be taken out of one workspace.** This is blocked while they remain a billing member, and the same holds for organization admins. Change the organization role first.

**They should see only a few workspaces.** Demote them to organization user or developer. They lose every workspace except those where a role was manually assigned to them, and you add them to any others by hand. They cannot be given Workspace Billing in those few, because that role is inherited from the organization `billing` role and is never assigned manually.

**A colleague needs Workspace Billing too.** Promote the colleague to the organization billing role. Promotion to billing or admin brings automatic access to all workspaces, so confirm that such broad access is acceptable.

**Someone suggests removing them from the organization and inviting them back.** Prefer a role change. Removal from the organization archives the member's personal API keys. A new invitation does not restore archived keys, so the returning member would need to create new ones and update anything that used the old ones.